# Before and after: everyday improvements in Claude Code 2.1.341

Claude Code 2.1.341, released December 9, 2026, smoothed several routine interactions in the terminal, in VS Code and at claude.ai/code.

| Area | What 2.1.341 changed |
|---|---|
| Compaction | `/compact`, auto-compact and `/rewind` began writing their summary directly. Dropping the preliminary draft made them faster. |
| Plan approval | Text typed while "Yes" is selected started going to Claude as feedback on the plan. |
| VS Code prompts | Permission prompts and questions stopped taking the keyboard away from the message box. |
| Claude Code on the web | Subagents began resuming automatically after a cloud session restart. |
| Remote Control: review | A session's Changes pane at claude.ai/code gained "Compare against". |
| Remote Control: new sessions | Choosing a location became two steps, first a computer and then one of its folders. |

Three rows need more detail. The VS Code change means that a message in progress can be finished even when a prompt pops up partway through. Resumed subagents in a cloud session remain interactive, because their permission prompts can still be answered after the restart. "Compare against" works on the commits that a session has pushed and sets them beside another GitHub branch, so the session's work should be pushed before it is compared.